**Why `mkdir` can't create `/mnt` on a Mac**

The read-only root volume of macOS stops `mkdir` from creating `/mnt`, yet a self-hosted Claude Managed Agents worker needs `/mnt/memory` for memory stores (beta). The workaround, which Anthropic tested with the `ant` CLI worker on macOS 26.7.1, takes administrator rights. Create `/System/Volumes/Data/mnt/memory` on the writable data volume. Then make `/mnt` a symbolic link to `/System/Volumes/Data/mnt` by adding a line to `/etc/synthetic.conf`.